**Q: New here. I'd like to propose changing how MCP tools and prompts behave, and maybe what a session means to an app. Should I take that to the Transports Working Group?**

That isn't the right home for it. Application-layer behavior of Model Context Protocol (MCP) primitives such as tools, resources, prompts, tasks, agents, or events is out of scope for the Transports Working Group. The exclusion specifically includes application state, the meaning of an application session, task lifecycle, and event or subscription semantics. There is one point of contact: where such a feature depends on transport binding or message-flow behavior, the group coordinates on it. It handles the transport implications without taking ownership of the application-layer feature.